**My worry is that the WooCommerce Customer Support by Chatway plugin only handles AI replies and has nothing for getting a chat to a human agent. Is that so?**

No. The plugin includes chatway-smart-routing, a skill that identifies Chatway conversations requiring human assistance and routes them to the right support agents. Its description in the Claude marketplace lists four uses: support escalations, live chat handoffs, ticket assignment and helpdesk routing. Two other skills in the same plugin also touch on handoffs. Human handoff requests are among the event callbacks that chatway-real-time-events handles, and chatway-customer-context is meant for requests such as a handoff brief.